**`$client->beta->files` and the `Anthropic\Beta` classes**

`$client->beta->files` is the Anthropic PHP SDK's beta namespace for the Files API, and its classes are found in `Anthropic\Beta`. It serves Files features that are in beta, with beta names passed in `betas`. Regular file operations use the stable namespace:

```php
$client->files
```

From PHP SDK 0.45.0 onward, `$client->beta->files` no longer sends the `files-api-2025-04-14` header; releases before it do.